The Pitch Agent pitch-deck skill in Anthropic's anthropics/financial-services GitHub repository has a formatting rule for arrows and flow indicators. If they are used, they must be PowerPoint shape objects rather than text characters, created with PowerPoint's shape tools or through XML shape elements. Text-based arrows (→, ⟹) should not appear in the final presentation. The XML implementation of arrow shapes is covered in the skill's `xml-reference.md` file.